You may want to hand Claude a file in Claude Code without remembering its exact path. Claude Code can list all the files within reach so that you can find the one you need. To bring up that list, enter the `@` character and follow it with the Tab key. This is the autocomplete for @-references, the syntax that loads a file or directory into Claude's context.